An owner wildcard in Claude Code is a `github` plugin marketplace entry whose `repo` value has the form `"<owner>/*"`. Such an entry matches every repository under the named GitHub owner, so one line covers a whole account. Claude Code honors owner wildcards in two keys only: `strictKnownMarketplaces`, the managed allowlist of marketplace sources that users may add and install plugins from, and `blockedMarketplaces`, the marketplace blocklist. The feature requires Claude Code v2.1.223 or later.